A Go service for a moving company records where an agent's cleaned-up notes will live. It reads the location the moment the job leaves the queue, and some database rows end up blank.

The job is a dream, the research-preview Claude Managed Agents feature that builds a reorganized memory store from an existing store and past sessions. A status of `running` does not guarantee that the output is listed yet. The workflow first clones the input store, and the output store ID appears shortly afterward, so the array can briefly be empty. Its name is `Outputs` in Go and C#, and `outputs` elsewhere.

The fix is to check that `Outputs` has an entry before reading it and to poll the dream again if it has none. For a fully populated store, the service waits until `Status` is `completed`.